Scripts that set up Enterprise Frontier Safeguards (EFS, beta) through the Claude Admin API can hit a step that is done in the Claude Console. For an organization with a Business Associate Agreement (BAA), EFS is turned on there, with the protected health information checkbox selected. The signal that this is needed, on a request to attach your own Amazon S3 bucket or to create a workspace with that bucket attached, is the code `baa_confirmation_required`.